Suppose Claude API calls from Python must go to a server at `http://my.test.server.example.com:8083` and travel by way of a proxy at `http://my.test.proxy.example.com`. With the Anthropic Python SDK, both addresses are supplied when the client is built. The server address belongs in `base_url`, while the proxy address goes to `DefaultHttpxClient(proxy=...)`, the SDK's synchronous HTTP client class, which is then given as `http_client`.

```python
from anthropic import Anthropic, DefaultHttpxClient

proxied = DefaultHttpxClient(proxy="http://my.test.proxy.example.com")
client = Anthropic(
    base_url="http://my.test.server.example.com:8083",
    http_client=proxied,
)
```